"What's the soil moisture in the north, east and river fields?" a farm manager asks an irrigation app built on `claude-opus-5-6`. The logs show that the Python backend queried just the north sensor, since it grabs one request from the reply with `next(...)` and moves on.

Those three readings don't depend on each other. When Claude has multiple independent tool calls to make, the Claude Messages API might return several `tool_use` blocks in a single response, which is known as parallel tool use. The agentic loop therefore has to visit every such block in `response.content`:

```python
for block in response.content:
    if block.type == "tool_use":
        result = run_tool(block.name, block.input)
```

Here `run_tool` is the app's own function for executing a named tool. The type check matters because a response can also contain text blocks.